`OTEL_METRICS_INCLUDE_RESOURCE_ATTRIBUTES=false` tells Claude Code to send custom OpenTelemetry attributes in the OTLP resource block only. The attributes concerned are the ones you define with `OTEL_RESOURCE_ATTRIBUTES`, such as a department or team label. By default, Claude Code places them in the resource block and also on metric datapoints and events, and high-cardinality values on datapoints increase storage cost in your metrics backend.

```bash
export OTEL_METRICS_INCLUDE_RESOURCE_ATTRIBUTES=false
```